**I assume Claude Duet stops working when I step away for the evening. Is that right?**

No. Claude Duet, Anthropic's proactive agent for work, has its own computer and browser in the cloud, so it can keep working while you're away. You talk to it in one ongoing conversation, the way you would message a teammate. You also aren't limited to straightforward tasks, because you can hand it objectives instead. For example, you could give it an objective in that conversation before you leave, and it can continue working on it from its cloud computer.